Making someone an Owner in a Claude Enterprise organization means custom roles no longer shape their access, because Owners draw permissions directly from the Owner role. An organization may want a person to have an Owner's full admin rights while group-assigned custom roles still decide which capabilities, connectors, and models they use. A beta permission on custom roles, Owner access, provides that combination. Its reach equals the Owner role and does not extend to the Primary Owner role.